The tool primitive of the Model Context Protocol (MCP) covers functions that Claude decides to call. It can be seen at work in Claude's official chat interface when a user asks Claude to perform calculations or execute code. Claude automatically decides to use the tools available to it, such as JavaScript execution, in order to provide accurate results.